**Policy-as-code enforcement in Claude Code**

Policy-as-code enforcement is a practice recommended in Anthropic's guide "Scaling agentic coding across your organization". A team writes explicit security policies into its CLAUDE.md files, where Claude Code can reference them. The guide offers three sample policies:

- "All database queries must use parameterized statements"
- "API endpoints require authentication middleware"
- "No hardcoded secrets in configuration files"